Which ID goes in the reply? A developer wiring booking data into an escape-room chain's assistant sees one starting with `toolu_` and another starting with `srvtoolu_`, and both turn up in a field called `tool_use_id`.

Programmatic tool calling lets Claude's code call your tools from a code execution container (`code_execution_20260120` or later), and it uses the two IDs for different blocks. Your `tool_result` answers a single programmatic `tool_use` block, so it references that block's `toolu_...` ID:

```json
{"type": "tool_result", "tool_use_id": "toolu_abc123", "content": "..."}
```

The final `code_execution_tool_result`, which the Claude API returns when the code finishes, references the `srvtoolu_...` ID of the code execution call, such as `srvtoolu_xyz789`. That same value appears as `caller.tool_id` on the `tool_use` block. When replying, the developer copies the block's `id`, not `caller.tool_id`.